**Server-side fallback billing by attempt outcome**

Server-side fallback, in beta on the Claude API, sends a refused request to another model, and it bills each attempt according to how that attempt ended:

| Outcome of the attempt | Billed? |
| --- | --- |
| Answered the request | Yes |
| Declined partway through its output | Yes |
| Declined before any output | Only in the billed categories |
| Skipped by sticky routing, or couldn't start | No |

Sticky routing is the behavior that bypasses the first model on later turns when the request still includes `fallbacks`.